**Customer eligibility rules: when a platform has to follow them**

Customer eligibility rules come into play during Enterprise Frontier Safeguards (EFS) onboarding when the end customer itself serves Claude to customers of its own. EFS is in beta, and this applies on Claude Models on Google Cloud (Google managed). The standard onboarding steps are written for a new end customer who uses the platform's product and bucket, so this case is treated as special, and the platform is the party that must follow the rules.